`anthropic_beta_agent` in the Anthropic Terraform provider has given a default to custom tools since version 0.2.0: a custom tool with no `permission_policy` gets the value below, which Terraform plans, sends and saves, and which the plan shows.

```hcl
permission_policy = { always_allow = {} }
```

If a custom tool's policy was set outside Terraform, it has to be written in the configuration or listed under `ignore_changes`. Otherwise the next plan shows it going back to `always_allow`.